A collections attorney at a property management firm sends many small letters about overdue balances. She doesn't want them crowding the list of disputes her team follows, yet she still wants a record of what was written. The `litigation-legal` plugin in Anthropic's claude-for-legal repository handles this by leaving immaterial demand letters in the `demand-letters/` folder only. They are still a work-product record, but they are not tracked in the matter portfolio, so they get no row in `matters/_log.yaml`. The plugin's reasoning is that not every demand letter rises to a tracked matter: small-dollar payment demands and routine collections don't need a log row. Her letters remain in their own `demand-letters/[slug]/` folders with their intake notes, drafts and post-send checklists.